**Server-managed settings versus `~/.claude/settings.json` for Claude Code Remote rules**

Server-managed settings deliver deny rules for Claude Code Remote, Anthropic's built-in MCP server for cloud sessions, to Claude Code self-hosted sessions without any change to the runner. The alternative location is `~/.claude/settings.json` on the runner. Server-managed settings don't reach some sessions: those on a runner that sends model requests to Amazon Bedrock or Google Cloud's Agent Platform, and Claude Tag channel sessions. On runners of either kind, use the file. Self-hosted environments are in public beta on Team and Enterprise plans.